# How to set up the Anthropic Terraform provider for Claude Platform on AWS

These steps take you from no workspace to a working provider block, and then to a second workspace that Terraform creates.

1. **Create the first workspace in the AWS Console.** The provider block needs a workspace ID, so this workspace comes before any Terraform run. Note its ID and its AWS region.

2. **Write the provider block.** Put the ID in `workspace_id` and the workspace's region in `aws_region`. All four arguments are required:

   ```hcl
   provider "anthropic" {
     platform       = "aws"
     aws_region     = "us-west-2"
     aws_account_id = "123456789012"
     workspace_id   = "wrkspc_01AbCdEf23GhIj"
   }
   ```

3. **Make AWS credentials available.** Requests are signed with credentials that the provider takes from the default AWS credential provider chain. To use a named AWS profile instead, set `aws_profile` in the block.

4. **Confirm the account and the permissions.** The provider stops if the credentials come from any account other than the one in `aws_account_id`. Belonging to the right account is not sufficient: the credentials also need the permissions in the IAM policies documented for Claude Platform on AWS.

5. **Add more workspaces with Terraform if you need them.** An `anthropic_workspace` resource creates its workspace in the region given by the block's `aws_region`. With the block above, that is `us-west-2`:

   ```hcl
   resource "anthropic_workspace" "research" {
     name = "research"
   }
   ```

6. **Use the new workspace from a separate configuration.** Apply the configuration that holds the resource first. Afterward, set the new workspace's ID as `workspace_id` in the provider block of a second configuration.